**Frame size, rotation and reference counting in Zoom Video SDK Linux raw video**

A rotation of 0, 90, 180 or 270 is one of the properties a raw video frame reports in the Zoom Video SDK for Linux, through `GetRotation()`. Width and height come from `GetStreamWidth()` and `GetStreamHeight()`, and the frame also answers `GetSourceID()`, `GetTimeStamp()` and the boolean `IsLimitedI420()`. Reference counting is done with `CanAddRef()` and `AddRef()`, which return `bool`, and `Release()`, which returns `int`. In the Zoom plugin's API reference (anthropics/knowledge-work-plugins), the class carrying these methods is `YUVRawDataI420`.

```cpp
// Reference counting
virtual bool CanAddRef() = 0;
virtual bool AddRef() = 0;
virtual int Release() = 0;
```